# Questions and answers: rollbacks and errored scans in the Plugins API

These answers concern content scans of plugin versions on Claude Platform. The Plugins API reports each scan in the version's `content_scan` object.

**Members lost our plugin to a scan. Can we give it back before the fix is ready?**
Yes, if it is organization-owned and in a `manual` marketplace. Point `served_version_id`, which selects the version members receive, at an earlier version whose scan does not withhold the plugin. When the fixed version's scan shows `pass` or `warn`, point `served_version_id` at the fix.

**Will the fix go out by itself after we upload it?**
No. The rollback pins the plugin, and the pin is permanent. From then on the fix is served only when someone chooses it.

**The scan is `errored` and `reason` is `null`. What happened?**
A compliance configuration, for example customer-managed encryption keys or zero data retention, kept the scan from running. As long as it is in place, a new scan is not possible.

**What can we do while that configuration remains?**
Store a new version. It is not scanned, and it reads `content_scan: null`. Note the difference between the two nulls: one is the `reason` of an errored scan, and the other is the whole `content_scan` value of an unscanned version. After the configuration is removed, get a new scan.

**Why does our response say `scan-unavailable` rather than `scan_unavailable`?**
The request sent the `ce-plugins-2026-09-01` beta. Under that beta, the errored-scan reasons `scan_invalid_archive`, `scan_did_not_finish` and `scan_unavailable` arrive with hyphens in place of underscores, so match on the form your requests receive.